**How to Find a Zoom Meeting by Topic and Retrieve Its Assets**

These steps follow the semantic search and meeting assets path in the zoom-mcp skill of the partner-built Zoom plugin, found in Anthropic's knowledge-work-plugins repository. The path uses tools of the Zoom MCP server and suits a user who begins with content, a topic or a time range.

**1. Check the prerequisites.** The scopes `meeting:read:search` and `meeting:read:assets` are required. For useful recap data, enable Zoom AI Companion features such as Smart Recording and Meeting Summary.

**2. Search.** Call `search_meetings` with a query in `q`, a date range in `from` and `to` written as year-month-day, and a `page_size`:

```text
search_meetings
  q: "Q4 budget discussion"
  from: "2026-03-01"
  to: "2026-03-06"
  page_size: 20
```

If the call fails with a missing scope, add `meeting:read:search`.

**3. Pick a meeting and fetch its assets.** Pass the chosen meeting's ID or UUID as `meetingId`:

```text
get_meeting_assets
  meetingId: "MEETING_ID_OR_UUID"
```

A missing-scope failure here is fixed by adding `meeting:read:assets`.

**4. Read the result.** Expect a bundle of meeting-linked assets. According to the skill, it can include AI summary or recap-linked content, recording references, linked documents and whiteboard links. Check a current live response before hardcoding exact field names, because the skill warns against doing so without that check.

**5. Handle weak results.** When the search returns sparse or low-quality results, turn on Smart Recording and Meeting Summary and widen the date window. If the user really wants post-meeting recording content, fall back to the `recordings_list` tool.